**Should the app remember earlier requests?**

Tariq works on a desktop assistant that connects to several Model Context Protocol (MCP) servers. A ticketing server often asks the assistant's model for short summaries. Tariq has added a cache that stores each request's conversation and prepends it to the next request from that server.

Those requests are MCP Sampling, the mechanism through which a server obtains a model completion from the client without needing its own API key. The specification says that the list of messages in a sampling request should not be retained between separate requests. Tariq's cache does exactly that, so he should remove it and send the model only the messages of the current request.

As of protocol version `2026-07-28`, Sampling is deprecated. New implementations should not adopt it, and existing ones should migrate to direct integration with LLM provider APIs.